# Choosing How to Check a Claude Science Analysis

After Claude has run code with Claude Science, the research tools that can be turned on in Claude, you have several ways to scrutinize the result. The right one depends on what you want to know and how much usage you are willing to spend.

| What you need | What to do |
| - | - |
| To understand where one number or figure came from | Ask Claude in the conversation how it was made |
| To have Claude check its work at a moment you pick | Run the Reviewer from the chat's activity panel |
| To have Claude check its work without starting the Reviewer yourself | Turn on auto-review |

**Asking Claude** suits a narrow question. If a single p-value or plot looks surprising, ask how it was produced.

**The Reviewer** is a check you start by hand. In a chat, it lives in the activity panel, and you run it once Claude has executed code with Claude Science.

**Auto-review** is the second way to have Claude check its work after running code. Its cost is that it draws down your usage faster. If usage is tight, leaving auto-review off and running the Reviewer at the points you care about avoids that extra draw.

One exception affects organizations that use Claude Science in Cowork tasks rather than in chat, such as those with zero data retention for Claude Code or with **Chat and Cowork unified** turned off. Auto-review doesn't run in Cowork. There, the Reviewer is started with **Review** in the task's side panel, in a new task in the Claude desktop app, version 19.56994.0 or later.